A readable label for External Storage in the Claude API can run from 1 to 255 characters, or it can be null when the storage should have no name. That label is all that the request body of the beta endpoint `POST /v1/organizations/external_storage/{external_storage_id}` (Update External Storage) carries. The body has a single parameter for it, `display_name`.